**Anthropic's inbound IP addresses**

Anthropic's inbound IP addresses are the destinations your network connects to when it reaches the Claude API, Claude Console, and claude.ai, including Team and Enterprise plans.

IPv4:

```text
160.79.104.0/23
153.61.224.0/22
```

IPv6:

```text
2607:6bc0::/48
```

Networks that restrict outgoing traffic should allow connections to these ranges. They don't apply to API requests on Claude Platform on AWS or Claude Models on Google Cloud (Anthropic managed).